Keeping an agent's cost down, or honoring a request for no workflow runs, requires an explicit opt-out on the `multiagent_20261001` type of Claude Managed Agents (beta), since that type enables dynamic workflows unless told otherwise. Once the opt-out is in place, subsequent updates can leave the field unmentioned and workflows stay off. An update that passes `workflows: null`, however, switches them back on. The value that performs the opt-out is this one:

```json
"workflows": {"type": "disabled"}
```